Marta runs operations at a small online furniture shop. Her developer has been told to connect the shop to a shipping API that neither of them has used, and she wants Claude to have a reference for it on hand instead of relying on pasted fragments of documentation.

The Claude plugin marketplace lists a plugin for this job, named Voila API. Its listing describes it as "a definitive integration guide for the Voila API by The Despatch Company." That wording is the listing's own description. An integration guide fits Marta's need because, according to the listing, the plugin equips Claude with knowledge of Voila's REST API schemas, shipment workflows and courier management capabilities. Her developer installs the plugin and then asks Claude about whichever Voila API operation comes up next, starting with a prompt such as "Show me how to authenticate with the Voila API".